To keep things tidy, a developer at a pet-sitting marketplace files her helper roles under the IAM path `/anthropic-efs-tools/`. One of them should read conversation transcripts from a Claude-based matching assistant, but S3 refuses all of its calls.

The path is the cause. On a customer-held Amazon S3 bucket set up for Enterprise Frontier Safeguards (EFS), two bucket policy statements deny `s3:*` based on the caller's ARN. `OnlyThisStacksAnthropicRoles` matches `role/anthropic-efs-*` in any account. `NoAnthropicRoleUnderAPath` matches `role/*/anthropic-efs-*`. The only exceptions are roles in the bucket's own AWS account, with no path, named `anthropic-efs-<role_digest>-*`, where `role_digest` is the 20 characters that make role names specific to this bucket.

She should recreate the helper with `anthropic-efs-` in neither its name nor its path, and leave the bucket policy unedited. The same rule covers the role that runs Terraform.